A user working in a `.git/` repository that is continuously synced to Diversion may ask something that can be answered only from the AI conversations captured for that repository's commits. The Diversion plugin for Claude Code covers this Git-workspace case with a counterpart to its `ask-analyst` component, and the counterpart is named `ask-analyst-git`.